**`disableNonessentialTelemetry` in Claude Desktop on 3P**

`disableNonessentialTelemetry` ("Block nonessential telemetry") is a boolean managed-configuration key for Claude Desktop on 3P (third-party deployments), default `false`, available since version 1.2581.0. It blocks product-usage analytics, which contain no message content and come from both the app and Claude Code. Turning it on also stops Claude Code's error reports, its plugin auto-updates unless its settings allow them, and other nonessential requests to Anthropic. The key applies only while the app runs in third-party mode.